# Handoff Ticket: Claude API Access for the Production EKS Cluster

**To:** the teammate with Claude Console permissions for our Anthropic organization

Our `inference-worker` pod will call the Claude API through Workload Identity Federation (WIF), exchanging its Kubernetes-projected token for an access token. Anthropic needs three resources for that: a federation issuer (who signs the tokens), a service account (the Anthropic identity the pod acts as) and a federation rule (which tokens map to it).

**How to create them.** Open the Workload identity page at `platform.claude.com/keys/workload-identity`, click **Connect workload** and pick the **AWS** tile; the wizard creates all three. The Admin API accepts the same values if you prefer it.

**Issuer.** One is required per cluster. Keep `issuer_url` identical to the token's `iss` claim (shortened here), and use discovery mode because EKS issuers serve a public JWKS endpoint.

```json
{
  "name": "prod-eks-uswest2",
  "issuer_url": "https://oidc.eks.us-west-2.amazonaws.com/id/6FA42E7BFDE8549CB...",
  "jwks": { "type": "discovery" }
}
```

**Rule.** It checks the Kubernetes `sub` claim and the Anthropic audience. Fill in the real issuer, service account and workspace IDs.

```json
{
  "name": "prod-inference",
  "issuer_id": "fdis_...",
  "match": {
    "subject_prefix": "system:serviceaccount:inference:inference-worker",
    "audience": "https://api.anthropic.com"
  },
  "target": { "type": "service_account", "service_account_id": "svac_..." },
  "workspace_id": "wrkspc_...",
  "oauth_scope": "workspace:developer",
  "token_lifetime_seconds": 3600
}
```

**Out of scope.** Staging and development will arrive as separate tickets. Each environment gets a distinct rule, so please do not widen this `subject_prefix` to cover them.